# How to Log a Claude API Failure in Full with the Python SDK

A useful log line says what kind of failure occurred and which request it belongs to. In the latest version of the Anthropic Python SDK, `anthropic.APIStatusError`, the class for error responses, carries six fields:

| Attribute | Content |
|---|---|
| `status_code` | The HTTP status |
| `type` | `error.type` |
| `api_message` | `error.message` |
| `error_code` | `error.details.error_code`, if any |
| `details` | `error.details`, if any |
| `request_id` | The request ID |

**Step 1.** Put the `client.messages.create(...)` call in a `try` block.

**Step 2.** List the `except` branches from the most specific to the most general.

```python
import anthropic

client = anthropic.Anthropic()

try:
    client.messages.create(
        model="claude-opus-5-6",
        max_tokens=1024,
        messages=[{"role": "user", "content": "Name three rivers."}],
    )
except anthropic.EnforcedSpendLimitReachedError as e:
    print("spend cap:", e.api_message)
except anthropic.RateLimitError as e:
    print("other 429:", e.request_id)
except anthropic.APIConnectionError:
    print("no response")
except anthropic.APIStatusError as e:
    print(e.status_code, e.type, e.api_message)
    print(e.error_code, e.details, e.request_id)
```

The first branch matches a single error code, the second takes any remaining 429, and the last takes every other error response.

**Step 3.** Keep the connection message separate. `anthropic.APIConnectionError` means that no response arrived, for example after a timeout or a network failure.

**Step 4.** Let the log format tolerate gaps. Not every error has `error_code` or `details`.

**Step 5.** Read the log with retries in mind. Each printed line stands for a failure that survived whatever retries the SDK made, because errors surface only after those have failed.